**Identifying the display value from how update blocks look**

On Claude models that write progress updates, such as `claude-sonnet-5-6`, short notes before tool calls come back in `thinking` blocks as a beta feature of the Claude API. If those notes carry text yet look no different from the model's reasoning blocks, the behavior matches the thinking setting `display: "summarized"`. If an update block holds no more than a single thinking title, the setting at work is `display: "titles"`.